`webhook.site` appears in the Zoom plugin's OAuth guide as the fastest way to capture a Zoom authorization redirect once, with no local server:

```text
https://webhook.site/your-token
```

The callback shows up as a captured request, and the `code` parameter is in its query string. The service is not a full OAuth backend, so exchanging the code for tokens is still your job. Because the authorization code is sensitive, the guide says to exchange it immediately, use this option only for short-lived development testing, and avoid shared or long-lived capture URLs.